`downloads.claude.ai` must be allowed on the perimeter firewall for every Claude Desktop on third-party (3P) device that uses the standard installer, no matter how the app is configured. The host has two jobs. It delivers the VM workspace bundle and the Claude CLI binary, which the app fetches in the background or at session start. It also serves the Claude Code model catalog, which is signed picker metadata that the app polls every 5–15 minutes.